Hannah, a freelance developer, asked Claude to write tests first and then build a new inventory endpoint. It is taking longer than the one-line fixes she delegated yesterday, and she keeps the browser tab open, wondering whether she must stay.

She can leave. Her task is running in a Claude Code cloud session, a Claude Code session on cloud infrastructure that works with her GitHub repository and continues after she leaves the page. A test-driven task, in which Claude writes tests and then implements code to pass them, runs longer than a simple code change. Claude iterates on the implementation, using test failures to find and fix problems, and all of that can complete in the background. When Hannah reviews the pull request, both the tests and the implementation are ready, and the passing tests give her confidence that the solution works.